The `usage.iterations` entry named `fallback_message` tells your code that a message thread can't go on from this response. A message thread (Claude Messages API beta, header `message-threads-2026-08-12`) is a server-stored conversation that keeps a single model, so the API doesn't store a response containing that entry. Send a new create request with `"thread": {"type": "create"}` and the full conversation from your own copy, which includes that response and your next message. Leave the server-side fallback beta header on the request. The SDK's thread helper performs these steps.